The "Stress-test the rules" prompt in Anthropic's Claude Code Migration Kit instructs Claude to use a workflow and try the migration rulebook on a small number of real files, set by the placeholder `[3]`, before the translation fan-out begins. None of the translated code ships; rule changes are the only surviving output. The prompt accepts the cost of translating each file twice and throwing both versions away, noting that Run 1's bakeoff found a both-wrong bug that would have replicated across the whole fan-out.